BlueFlame AI, which builds analysis tools for lean investment teams on the Claude Platform, found Claude's vision capabilities crucial for analyzing financial documents rich with charts and graphs. Anthropic's case study makes this point in its account of why BlueFlame chose Claude, alongside trust, security and reliability. The case study does not say which Claude model version BlueFlame used.